RileyBot is an AI learning assistant for K-12 students, meaning pupils from kindergarten through the end of secondary school. It runs on Claude, Anthropic's model, through the Claude Platform. The assistant is meant to help students learn more effectively, and it also gives teachers and parents complete transparency into how children interact with the AI. In Anthropic's customer case study, RileyBot is listed under the education industry, with a small company size and a location in Europe.